# Checking five claims about Claude's incognito chats

An incognito chat is a temporary Claude conversation that isn't saved to chat history or to Claude's memory. People often describe the feature loosely, so each claim below is marked true or false.

**"The conversation is deleted the moment it ends." False.** An incognito chat stays out of your chat history, but it is retained for 30 days by default. An organization's custom data retention setting, available for Enterprise plans, can make that period longer.

**"Incognito chats are not used for training." True.** This is one of the ways in which they differ from regular chats.

**"Claude might surface something from an incognito chat when I ask it to search my old conversations." False.** When searching previous conversations, Claude won't pull information from incognito chats.

**"Going incognito means my time in Claude isn't recorded." False for users who have the monthly recap.** The recap is designed to leave incognito chats out. For anyone who has it, however, the time that Claude is open is still recorded, and that includes time in incognito chats.

**"The Compliance API skips incognito chats." False.** The Compliance API, which is available for Enterprise plans, includes them.

Sorted by effect, incognito mode keeps a conversation away from chat history, memory, past-chat search, and training. It does not remove the retention period, the open-time recording tied to the monthly recap, or the chat's inclusion in the Compliance API on Enterprise plans.